The payroll-prep skill is part of Claude's Small Business plugin, a bundle of task instructions (skills) and tool connectors available on Pro, Max, Ultra, Team and Enterprise plans. When it runs, payroll-prep checks timesheets, flags anything that looks off, and gets payroll ready for the user to submit. Submitting the run stays with the user. Its default tools are Gusto, Intuit QuickBooks, MYOB, NetSuite, Notion, Xero and Zoho Books, and customizing the plugin can point it at the tools a business actually uses.